`ant profile activate` and `ant auth logout` undo an admin sign-in with Claude's `ant` CLI. If you have another profile (stored sign-in), switch back to the one that was active before, for example with `ant profile activate default`. The admin credential stays on disk, and `ant auth logout --profile admin` revokes its tokens and deletes it if your next admin session won't need it. With no other profile, run `ant auth logout --all`. Finally, close the admin shell, or unset `ANTHROPIC_AUTH_TOKEN` and set `ANTHROPIC_API_KEY` again if you use it.